**Reading or changing a Google project's data controls from Python**

To check or modify the data controls on a Google project with the Anthropic Python SDK, you supply the project's `project_number`. That value fills the path /v1/organizations/providers/google/projects/{project_number}/data_controls, where GET fetches the controls and POST modifies them. Either way the result is a `BetaGoogleManagedProjectDataControls` object. The SDK calls are `retrieve` and `update`, found in the beta namespace at `client.beta.organization.providers.google.projects.data_controls`.

```python
# client: an Anthropic Python SDK client; params: request parameters
current = client.beta.organization.providers.google.projects.data_controls.retrieve(project_number)
changed = client.beta.organization.providers.google.projects.data_controls.update(
    project_number, **params
)
```